Reworking an agent loop for every model upgrade used to be one of the costs of building agents, by Anthropic's account. Development cycles also went to permissioning, state management and secure infrastructure. In describing a session at Code w/ Claude 2026, Anthropic said developers no longer have to handle this layer themselves, because a Claude Platform offering now does it for them. That offering is Claude Managed Agents.